The beta for workload authorization grants, the JWTs that identify an agent to an OAuth authorization server, runs on the Claude API as part of Claude Managed Agents, whose beta header is `managed-agents-2026-04-01`. Access is by request at https://claude.com/form/workload-authorization-grants, and you need it to test your server. The feature isn't eligible for zero data retention (ZDR), with one exception: self-hosted Managed Agents under Legacy ZDR. Sessions are stateful resources, so their transcripts persist until you delete them.